A person who wants to prepare and make plans based on what is in their calendar can use Claude in Chrome to do it. Claude Academy includes this task among the practical examples at academy.claude.com/use-cases and marks it as 10 minutes long. The title of that example is "Prepare and plan from your calendar".